**My requests to Claude Managed Agents on Amazon Bedrock go through fine, so my IAM setup is finished, right?**

Not necessarily, because that only covers one of two roles. One IAM role supplies the credentials that sign your requests to Amazon Bedrock. A second role is the one the session runs as, named in the agent's `execution_identity` unless the session names another. The session's role needs different permissions from the signing role, so a working signing role tells you nothing about whether the session's role is configured correctly.

Claude Managed Agents, which is in beta on Amazon Bedrock, also has its own `bedrock:` IAM actions. AWS's guide to Claude Managed Agents lists the permissions for both roles, so check each role against that list.